# Decision guide: which control restricts MCP skills?

Organizations have several ways to limit the skills that MCP servers supply to Claude Code. Some controls act on one claude.ai connector, and others act on a whole device. Connector controls are found by opening the connector in **Organization settings > Connectors**.

| Your goal | Control | Result |
| :- | :- | :- |
| Keep a connector's tools and remove its skills | Turn off **Skills from this connector** | Its skills are blocked, typed commands included, and its tools stay available |
| Require consent for a connector's skills and unconfigured tools | Set **Default restriction for unconfigured tools** to **Restrict to Always ask** | Claude needs approval every time it loads a skill |
| Block a connector's skills and unconfigured tools together | Set **Default restriction for unconfigured tools** to **Restrict to Blocked** | No skill loads, even by typed command |
| Turn off skills from servers other than connectors on a managed device | `disableDirectMcpSkills` set to `true` | Those servers' skills are off |
| Turn off connectors on a managed device | `disableClaudeAiConnectors` set to `true` | The connectors Claude Code fetches are off, with their skills and tools |

**When the device keys are needed.** A developer on a device you manage can sign in with a personal plan, an API key, or a long-lived token, and your organization's defaults don't apply to those sign-ins. Set both keys to `true` in a managed settings file or MDM policy to cover them.

**What these controls leave alone.** Per-tool controls on a connector have no effect on skills. Turning skills off also leaves normal resource reads from MCP servers allowed.